`undo_edit`, a command of Claude's text editor tool, did not carry over into `text_editor_20250429`. That version came out on April 29, 2025 as the release of the tool for Claude 4, and it removed the command. The remaining capabilities were maintained, so `view`, `create`, `str_replace` and `insert`, all present since the original `text_editor_20241022`, stayed available for working with files.